**Plan: keep the client, token and model ID from our Claude in Amazon Bedrock (`bedrock-mantle`) setup and just start calling the agents endpoints. Any holes?**

All three pieces need to change. The SDK calls Claude Managed Agents on Amazon Bedrock (beta) through a different client from the `bedrock-mantle` one, and neither the bearer tokens nor the model IDs from that setup work with Claude Managed Agents. Requests are signed with AWS credentials, and an agent's model is an inference profile ID such as `us.anthropic.claude-sonnet-5-5` in a US region.

Your dependencies stay the same, because the same SDK packages include the Managed Agents client. Upgrade the SDK you have with your package manager, or install the latest version on a fresh project.